# Kept, taken back or dropped: what happens to messages in the SDK thread helper

A message thread (beta on the Claude API, header `message-threads-2026-08-12`) keeps a conversation on the server for a short time, so later requests carry only new messages. The SDK thread helper also holds the full conversation in your process. When a turn goes wrong, it treats content in one of three ways.

**Kept.** A response that a fallback model wrote stays in the conversation. It is marked by a `fallback_message` entry in `usage.iterations`. The next turn sends the full conversation in a new create request with the `model` and `fallbacks` that you set, without waiting for a 404. A stream that ends partway is kept too: finished blocks and any text that arrived stay, nothing is retried, and the next turn is a full create request. Calling `send()` (Go, C#: `Send()`; Ruby: `send_message()`) with no messages resends the interrupted turn instead.

**Taken back.** With `stop_reason: "refusal"`, you receive the response, but the helper discards that turn and takes back the messages given to that call. The next turn opens a new thread from the conversation before the refusal, so rephrase. If you stop reading a stream after it shows a refusal, the result is the same.

**Dropped.** When a call fails before a response starts, for example on an API error, the messages given to it are gone, and you send them again.

Staged messages are an exception to the refusal rule. Messages added with `thread.append(...)` (C#, Go: `thread.Append(...)`; PHP: `$thread->append(...)`) or supplied when the helper was created survive a refusal and go out in the next create request. If one of them caused the refusal, start a new thread from the helper's params without it.